Faster sales velocity and higher productivity, leading to more deals won, are the aims that a seller-focused plugin in the Claude marketplace names for itself. The route it describes is placing its tools, insights and agents directly inside sellers' AI workflows. These aims are the listing's own claims, and the plugin that makes them is Highspot by Seismic.